# Decision guide: which Compliance API 429 is this?

HTTP 429 from the Compliance API has several possible origins. The request that was refused narrows them down. In the questions below, remote sessions are those that run in the cloud, and local sessions run on users' machines.

**Could total traffic have passed 600 requests in one minute?** That is the shared limit. It is counted per parent organization, across every `/v1/compliance/*` endpoint, and includes requests from Compliance Access Keys and from the Admin API keys of all linked organizations. For a standalone Claude Console organization, the count covers that organization's own Admin API keys. An integration that needs more should ask its Anthropic representative.

**Was it a remote session endpoint?** Those endpoints have a second request budget on top of the shared one.

**Was it the remote session list with `order_by=updated_at`?** That ordering has a lower limit.

**Was it the Security posture endpoint?** It enforces a lower limit of its own.

**Was it a project or file delete in the new projects experience?** Such deletes can use up a separate delete budget held by the parent organization.

**Was it the local session messages endpoint on a very large session?** The response might be "Server busy reading large transcripts". Despite the 429 status, this is neither a rate limit nor a limit placed on your organization.

Headers help with the diagnosis. Authenticated responses carry `anthropic-ratelimit-requests-limit` (the per-minute budget), `anthropic-ratelimit-requests-remaining` (what is left in the window), and `anthropic-ratelimit-requests-reset` (an RFC 3339 reset time). They normally describe the shared budget, but Security posture and the `order_by=updated_at` remote list can report their own limit there.